The maker of a houseplant-care app limits the lead agent to a few botanical garden websites, then wonders whether a pest-identification helper with a longer site list could fetch pages from anywhere on that longer list and pass them back.

It cannot. In Claude Managed Agents multiagent sessions (beta header `managed-agents-2026-04-01`), web tool domain lists layer and never widen. Each `web_search` or `web_fetch` call from a roster agent, meaning an agent the coordinator can spawn, must satisfy three sets of rules at once:

1. the agent's own `allowed_domains` and `blocked_domains`,
2. the lists of every agent that called it,
3. the coordinator's current lists.

Allow-lists intersect and block-lists union. If the pest helper needs another site, that site has to be on the coordinator's allow-list too. The helper's allow-list should stay inside the coordinator's: with disjoint lists the tool remains present, but every call fails with `url_not_allowed`.